Dr. Okafor directs a materials research lab and keeps a spreadsheet where scientists tick a box whenever they use Claude for their experiments. Half of them forget.

Since the institute is on a Claude Enterprise plan, an administrator with a `read:analytics` API key can replace the spreadsheet with Get Activity Summaries, `GET /v1/organizations/analytics/summaries`. It returns one entry per day, and Claude Science usage appears in three fields:

- `science_daily_active_user_count`: users with Claude Science activity on the requested day
- `science_weekly_active_user_count`: the same over the 7-day rolling window
- `science_monthly_active_user_count`: the same over the 30-day rolling window

These are counts of users, so they tell Dr. Okafor how many people were active. All three depend on the per-product breakdown: while it is not enabled for the organization, the response leaves them out. Data typically arrives with a 1-day lag.